**What "Manual" means in Claude Code's mode list**

If you see a mode called Manual in the Claude Code desktop app, in the CLI, or in the JetBrains or VS Code extension, it isn't an extra permission mode beyond the six available ones. Permission modes control the baseline approval behavior of a session, and Manual is the display label for one of them. You can write `manual` as the value because it works as an alias, but the underlying mode is `default`.